A real-estate listings company gives each product its own Claude Console workspace. The developer for the rentals product has her tunnel in the rentals workspace, which is not the organization's default, and she wants the Kubernetes install to be allowed to manage it.

With programmatic access, the Helm chart for MCP tunnels on Claude Platform (research preview) authenticates through a Workload Identity Federation rule. The Tunnels API authorizes against the workspace memberships of that rule's service account. A tunnel in a non-default workspace therefore takes two steps. She adds the rule's service account to the rentals workspace, then sets `api.wif.workspaceId` in `values.yaml`:

```yaml
api:
  wif:
    federationRuleId: "fdrl_..."
    organizationId: "00000000-0000-0000-0000-000000000000"
    workspaceId: "wrkspc_..."
```

The placeholders stand for her own rule, organization and workspace IDs.